Claude Marketplace purchases let an eligible organization that holds an Anthropic commitment direct a portion of that commitment toward eligible agents and products from participating partners. Only a portion of the commitment can be used this way, and both the organization and the product have to qualify. Anthropic notes that the spend comes from budget the organization has already approved, so buying this way requires no new budget request.